Skills that contradict one another, or that have grown too long or detailed for anyone to know their contents, are what a team ends up with when it keeps adding skills and automations and fails to maintain them. Miro's Kate Hostetler holds that such clutter lowers Claude's reliability instead of raising it. Speaking with Anthropic about Claude Cowork, the Senior Product Marketing Manager described this pattern as overbuilding, one of two extremes that teams fall into when adopting AI.